Creating, renaming and archiving workspaces for Claude Models on Google Cloud (Anthropic managed) all happen on one page of the Claude Console: **Settings > Workspaces**. A newly set up Anthropic organization doesn't start empty, because setup gives it exactly one workspace. Renaming and archiving work on any workspace except that original one, which is called the Default Workspace.